**`@anthropic-ai/sdk/lib/tools/CompactionControl`: a removed TypeScript module**

`@anthropic-ai/sdk/lib/tools/CompactionControl` belonged to client-side compaction in the tool runner of the Claude TypeScript SDK. Version 1.0.0 of `@anthropic-ai/sdk`, the first to use API version `2026-10-21`, no longer contains the module, and the `compactionControl` option is gone along with it. Because the option is absent from the tool runner's parameters type, the compiler flags it as an unknown property. It was already non-functional earlier: from v0.129.0, passing it threw an `AnthropicError`. Server-side compaction, which summarizes inside the API, is the replacement.